**Half of my Drive is Office files, PDFs and screenshots. Is Claude limited to Google's own formats?**

It isn't. With the Google Drive connector turned on in a conversation, Claude can read all of these from your Drive:

- Google Docs, Google Sheets, and Google Slides
- PDFs
- Word, Excel, and PowerPoint files
- OpenDocument text, spreadsheet, and presentation files
- PNG and JPEG images

Your Office documents and PDFs are covered, and so are screenshots saved as PNG or JPEG. Keep file size in mind, because the content Claude receives from a very large file can be incomplete, whatever the file's type.